A leftover API key in the shell environment overrides an access token. The Anthropic SDK and the `ant` CLI pick `ANTHROPIC_API_KEY` if it is set alongside `ANTHROPIC_AUTH_TOKEN`. To call the beta Usage and Cost Analytics API with a token, remove the key and export the token:

```bash
unset ANTHROPIC_API_KEY
export ANTHROPIC_AUTH_TOKEN="<access token>"
```

Callers using raw HTTP make the equivalent swap in headers, dropping `x-api-key` and sending the token with `authorization: Bearer`.